A skill, in Anthropic's guide "The AI investment firm," is "a set of instructions that Claude follows much like an employee would." Under the practice "write down methods as skills," senior people record in this form how they build a model or clear a break. The guide says that once a skill is written down, the whole team can work from it and the firm can improve it over time.